**When hooks don't fire in a project thread**

Hooks that never run and permission rules that have no effect are expected in a cloud thread of a Claude Code project, because neither is taken from the repository's `.claude/settings.json`. Tool calls can be approved within the thread itself. Hooks need a different kind of thread, one that Claude runs on your computer. That option, also the alternative for permission rules, is a Remote Control session. Pro, Max, Ultra, Team, and Enterprise plans offer Projects in public beta.